**Full setup of the commercial-legal plugin**

Full setup is the longer option in the cold-start interview of Anthropic's commercial-legal plugin (claude-for-legal repository), given as 15 minutes in the skill's preamble. Beyond what quick setup captures, it adds the team's real playbook positions on LoL (limitation of liability), indemnity, DPA (data processing agreement), term and governing law, calibrated to its side. It also records the one-thing deal-breaker, a full escalation matrix with dollar thresholds and automatic escalations, house style, the renewal-alerts destination, and positions extracted from signed agreements.